Rising Academies delivers Rori, its math tutor, and Tari, its teacher support tool, in a text-based format. Product Manager Owen Henkel said that across many regions where the organization works, people typically purchase mobile data in small amounts, "perhaps one gigabyte for a dollar." He noted that text conversations use significantly less data than video. For users on pay-as-you-go data plans, video content would be cost-prohibitive, so text keeps these Claude-based tools affordable.